**Q: We generate our Claude Code settings file with a build tool and it has grown a lot. Is there a cap on what `--settings` will load?**

Yes. The file you pass to `--settings` must be a regular JSON settings file under 2 MiB. With a larger file, `claude` exits with code 1 at startup and doesn't load it:

```text
Error: Settings file exceeds the 2MiB limit: /path/to/settings.json
```

Point the flag at a file that fits under the limit. Versions before v2.1.214 had no size check: Claude Code read whatever it was given, and a multi-gigabyte file or a device file such as `/dev/zero` made memory grow without bound.